A language-tutoring app received a summary of a long lesson from Claude. The developer's first idea was to copy out the readable text, tidy the wording and store only that string.

With on-demand compaction on the Claude API (beta), the summary arrives as a `compaction` block containing text and a `signature`, and the block must be kept exactly as returned. The app swaps the messages that it sent for the returned assistant message. From then on, each request carries exactly one `compaction` block, placed first, along with the `compact-2026-09-04` beta header.

In the Python SDK, where `summary` is the response to the compaction request:

```python
if summary.stop_reason == "compaction":
    history = [{"role": "assistant", "content": summary.content}]

history.append({"role": "user", "content": "Quiz me on today's verbs."})
response = client.beta.messages.create(
    model="claude-opus-5-6",
    max_tokens=2048,
    betas=["compact-2026-09-04"],
    messages=history,
)
```

Passing `summary.content` through untouched preserves the signature.